A freelancer building a recipe-site agent with the TypeScript Agent SDK sees her approval callback log `mcp__recipes__delete_recipe`. She is about to copy that long string into a rule for the tool.

The rule is an `McpServerToolPolicy`, an entry in an in-process MCP server's `tools` list, and it expects a shorter name:

```typescript
type McpServerToolPolicy = {
  name: string;
  permission_policy?: "always_allow" | "always_ask" | "always_deny";
  org_max_permission?: "allow" | "ask" | "blocked";
};
```

The `name` field holds the tool's bare name as passed to `tool()`, without the `mcp__<server>__` prefix. Only `name` is required; the other two fields are optional. Her entry therefore reads:

```typescript
{ name: "delete_recipe", permission_policy: "always_ask" as const }
```

On an in-process server, `always_allow` and `org_max_permission` are both ignored. Policy entries need Agent SDK v0.3.301 or later and Claude Code v2.1.301 or later.